An engineer maintains a log-analysis agent on Claude Haiku 4.5 and knows that this model discards reasoning from earlier turns. She budgets space for large log excerpts as though the reasoning were gone immediately, then finds the request that returns search results is bigger than she planned.

Tool use delays the removal. Claude Haiku 4.5 is among the models on which the Claude API strips previous thinking blocks, the blocks holding Claude's reasoning. Even so, a thinking block that accompanies a tool request remains in the input next to its tool result, and it uses up context window space until the next user turn arrives.

Her budget for the tool result request should include that thinking block along with the tools, user message, text response, tool use and log excerpt. She should return the block unmodified, signature included. Its tokens stop counting once a new user turn follows the tool use cycle.